Turning remarks on a git diff into a prompt takes two steps in one kind of interactive HTML tool: the reviewer reads the syntax-highlighted diff and clicks the lines that deserve a comment, and the tool folds those comments into a generated code review prompt. This behavior describes the playgrounds made with the diff review template, part of the playground skill in the GitHub repository anthropics/claude-plugins-official.